# Troubleshooting Claude Code: "Not published: that file is on a network share"

**Symptom.** Claude tries to publish an artifact, which it does from a file through the Artifact tool, and the tool result reads:

```text
Not published: that file is on a network share. Publish a file from this session's folders instead.
```

**Cause.** The file's path names a network host. Two kinds of path trigger the refusal:

- On Windows, a `\\server\share` path that isn't under a mapped network drive passed at launch with `--add-dir`
- On macOS or Linux, an automount path such as `/net/<host>/page.html`

Looking up a path like this contacts the host it names, and on Windows the contact can send that host your credentials. Claude Code therefore neither reads the file nor publishes it.

**Fix.** Pick the case that matches your need.

1. *You don't need that exact file.* Do nothing. The message already tells Claude to publish a file from the session's own folders.
2. *You need that exact file.* Copy it into a folder on a local disk and ask Claude again.
3. *You want to publish straight from the share on Windows.* Map the share to a drive letter and pass that drive when Claude Code starts. In PowerShell:

   ```powershell
   net use Z: \\server\share
   claude --add-dir Z:\
   ```

   Claude can then publish files from `Z:`. Running `/add-dir` on the drive in the middle of a session isn't enough.
4. *You want to publish from the share on macOS or Linux.* Mount it at a directory, such as one under `/mnt` or `/Volumes`, and publish from that path rather than from the automount path.